`requestOptions.facetFilters` is an array of FacetFilter objects, the structured filters of a Glean `/rest/api/v1/search` request. Separate entries in the array are AND'd together. Inside one FacetFilter, the items in `values` are OR'd. Each item pairs a `value` with a `relationType`, which is one of `EQUALS`, `ID_EQUALS`, `LT`, `GT` or `NOT_EQUALS`. The enterprise-search skill's API reference gives the item's shape as follows:

```json
{"value": "...", "relationType": "EQUALS"}
```